# Legora on the Claude Marketplace

Legora is a legal work platform powered by Claude, and organizations can buy it through the Claude Marketplace. The headline of its Marketplace listing states the scope in one line: "Run matters end to end, across jurisdictions and languages."

The product at the center of the listing is Legora aOS™, which Legora's description calls "the agentic operating system for legal work." The listing presents it as a way to run an entire matter from beginning to end, and it names three dimensions that this coverage spans: jurisdictions, languages, and every stage of legal work. The emphasis falls on the whole matter rather than on one isolated step.

Under the heading "What you can do," the listing names four activities that users can carry out on the platform:

1. Legal research
2. Contract review
3. Due diligence
4. Drafting

Purchasing is tied to an organization's relationship with Anthropic in one specific way. An organization that has an existing Anthropic commitment can apply that commitment to Legora through the Claude Marketplace. The offer is conditional on such a commitment already being in place. For working out how to proceed, the listing gives a single instruction: "Contact our team to find the right path for your organization."